**I test for `email_verified == False` on Claude ID tokens and it never fires. Does that mean every address is verified?**

It doesn't. In Sign in with Claude (beta), the `email_verified` claim is either `true` or absent, so a comparison with false misses the unverified case. Treat absence as its own branch. The claim matters when the token's `sub` (the per-app user identifier) is new and an existing account has the same email address:

* **`true`:** use that account, with no login to it required.
* **Absent:** make the user log in to that account once to prove that it's theirs, even when the browser already has a session for it. If they log in to a different account, don't link it.

Once the match is established, store the `sub` and start your own session.